An exemption from a state consumer privacy law can change which framework governs an activity without making that activity lawful. The use-case-triage skill in Anthropic's claude-for-legal privacy-legal plugin makes this point about GLBA-covered processing: federal limits such as § 6802(a)-(c), which concerns the sharing of nonpublic personal information (NPI), continue to apply, and GLBA becomes the governing framework. The exemption that the skill cites for this case is § 1798.145(e) of the CCPA.